**Independence and repeatability in eval trials**

An eval of an agent built on the Claude API consists of trials, each one a (case, rep) pair: a single test case on a single repetition. Two properties let scores from these trials be compared. Trials must be independent of one another, and their setup must be repeatable from run to run.

Independence comes from a clean start. Every trial opens in a fresh environment containing nothing from its predecessors: no files, no rows, no git history, no environment variables and no cached results. Sharing state breaks the eval in three ways. One case's side effects reach another case's score, as when a row deleted in the third case makes the ninth fail. An agent can read hints left by an earlier run, such as a commit that already holds the fix. Results also become dependent on execution order, so reshuffling the cases changes the numbers.

Repeatability concerns variance that the setup itself injects. Four common sources have nothing to do with the system under test:

- randomness with no seed
- unordered iteration whose output reaches the model or the grader
- paths that depend on a timestamp
- stochastic simulators run without a fixed seed

The remedy has three parts. Seeds are pinned. Anything whose order matters is sorted, for example a list of fixture files that is pasted into a prompt. Sampling parameters are set to the values the app will use in production.

The two properties need separate checks, because a freshly reset environment can still be populated by an unseeded script, and a fully seeded run can still leak files between trials.